**A managed settings file inside the runner image**

Files deployed to users' devices never reach Claude Code cloud sessions, but one file-based source can: a managed settings file in the runner image. Whether it takes effect depends on how Claude Code combines managed sources. Sessions read it when they are routed to a self-hosted environment. If such a self-hosted session runs on Amazon Bedrock or on Google Cloud's Agent Platform, server-managed settings pushed through the admin console aren't delivered to it.